**Claude Tag Google connector: use in existing threads**

A Claude Tag Google connector lets Claude read Google Drive, Google Calendar, or Gmail in channels where it's on. In a thread that already existed, the way to use it is to ask Claude to use the service by name, for example by telling Claude to look in Google Drive for a particular document. Automatic pickup is what new threads get; they take up the connector on their own.